**Textbook passage: one application, several runtimes, on Claude Platform on AWS**

An application often runs in more than one place: a laptop, a GitHub Actions job, an ECS container, an EC2 instance. On Claude Platform on AWS, the primary authentication method is AWS IAM with Signature Version 4 (SigV4), which signs requests with AWS credentials. SigV4 ties into existing IAM roles, policies and auditing. The alternative, an API key, suits scripts and local development, and it shares the same base URL and request format.

With SigV4, credentials are set up through a method that the SDK supports. The AWS default credential provider chain, the standard list of places where AWS credentials are found, has an entry for each runtime:

- **Laptop:** the shared files `~/.aws/credentials` or `~/.aws/config` (SSO and `credential_process` included), or the variables `AWS_ACCESS_KEY_ID`, `AWS_SECRET_ACCESS_KEY` and `AWS_SESSION_TOKEN`.
- **GitHub Actions or IRSA:** web identity, through `AWS_WEB_IDENTITY_TOKEN_FILE` and `AWS_ROLE_ARN`.
- **ECS:** container credentials.
- **EC2:** the instance metadata service (IMDS).

Credentials identify the caller, while two other variables identify the destination. SDK clients read the workspace ID and its region from the environment with no extra code, and one AWS CLI command tests the credentials:

```bash
export ANTHROPIC_AWS_WORKSPACE_ID='wrkspc_01AbCdEf23GhIj'
export AWS_REGION='us-west-2'
aws sts get-caller-identity
```

Valid credentials are only part of the preparation. Before the first call, the developer also needs an active AWS account with a Claude Platform on AWS subscription, the AWS CLI installed and configured, outbound web identity federation enabled on the account (a one-time step), the workspace ID, and the required IAM permissions.